# How to Lay Out and Build ZoomVideoSDKBot with CMake

`ZoomVideoSDKBot` is the C++ project in the Video SDK Linux session-join example of the partner-built Zoom plugin (anthropics/knowledge-work-plugins). These steps match its `CMakeLists.txt`.

1. **Check the toolchain.** The project needs CMake 3.14 and compiles as C++17. GLib is found through pkg-config, under the module name `glib-2.0`.
2. **Place the sources.** The build compiles two files, `src/main.cpp` and `src/BotDelegate.cpp`.
3. **Place the headers.** Include paths cover `include` and `include/zoom_video_sdk`, along with GLib's include directories.
4. **Place the SDK libraries.** The linker searches `lib/zoom_video_sdk`.

The lines that find GLib, link the libraries and set the output are these:

```cmake
find_package(PkgConfig REQUIRED)
pkg_check_modules(GLIB REQUIRED glib-2.0)

target_link_libraries(${PROJECT_NAME}
    videosdk
    ${GLIB_LIBRARIES}
    pthread
)

set_target_properties(${PROJECT_NAME} PROPERTIES
    BUILD_RPATH "${CMAKE_SOURCE_DIR}/lib/zoom_video_sdk"
    INSTALL_RPATH "${CMAKE_SOURCE_DIR}/lib/zoom_video_sdk"
    RUNTIME_OUTPUT_DIRECTORY ${CMAKE_SOURCE_DIR}/bin
)
```

Both RPATH properties, which give the executable its library search path, point to the same SDK directory. The finished executable is written to `bin` under the source directory.

5. **Run the bot.** It expects a session name, a user name and a JWT token, in that order, and accepts a session password as an optional fourth argument:

```bash
./ZoomVideoSDKBot "test-session" "Bot" "$JWT_TOKEN" "password123"
```

Leaving off the password makes the bot use an empty string. Supplying fewer than the three required arguments (`argc < 4`) makes it print its usage line and return 1.